**Telling the newest plugin upload from what members receive**

Uploading a plugin in Claude Enterprise never alters an existing version. Each upload adds a fresh one that cannot be changed, regardless of whether a Git synchronization, claude.ai or the Plugins API supplied it. A plugin can thus have several versions, and the newest is not always the one members get. To see what members are being served, read `served_version_id` on the plugin. For the most recent version, read `latest_version_id`.